# Briefing: locating entry areas on flat PDF forms

**Subject:** the "Non-fillable fields" procedure in FORMS.md, part of the pdf skill in the research-agent demo of anthropics/claude-agent-sdk-demos.

**Situation.** When a PDF has no fillable form fields, Claude must work out by sight where data goes and place it there as text annotations. Four steps are mandatory: convert the PDF to PNG images and determine bounding boxes, create a JSON file of field information together with validation images that show the boxes, validate the boxes, and fill in the form with them.

**Two boxes per text field.** During the first step, visual analysis, each text field gets one bounding box (an enclosing rectangle) for its label and another for its entry area. FORMS.md states that the two "MUST NOT INTERSECT". The entry box includes only the space where data is entered, which is usually immediately beside, above or below the label, and it needs enough height and width to contain its text.

**Placement by layout.**
- A label inside a box puts the input area to the right of the label, extending to the edge of the box.
- A label before a line puts it above the line, across the line's entire width.
- A label under a line, common for signature and date fields, also puts it above the line at full width.
- A label above a line means the area runs from the bottom of the label down to the line, again at full width.

**Checkboxes.** The target is the small square (□), which can stand to the left or right of its label. Label text such as "Yes" or "No" stays outside the entry box, which covers only the square.